**`/loop` availability in Claude Code 2.1.248**

The `/loop` command changed in Claude Code 2.1.248 on August 27, 2026. Two of its behaviors became always available: the self-paced dynamic mode and the autonomous default that applies when no prompt is given. The change included sessions running on Bedrock, Vertex and Foundry.